# Slow tool, quick tool, wait tool: a comparison for Claude's async tools

Reading only the `tools` list of an async loop on the Claude Messages API, you could not find a setting that marks the slow tool. In Anthropic's Python example, the background tool and the instant tool are both plain custom tools with `name`, `description` and `input_schema`:

```python
tools = [
    {
        "name": "run_tests",
        "description": "Run the test suite of one package. A run takes minutes.",
        "input_schema": {
            "type": "object",
            "properties": {
                "package": {"type": "string", "description": "The name of the package"}
            },
            "required": ["package"],
        },
    },
    {
        "name": "list_packages",
        "description": "List the packages in the repository.",
        "input_schema": {"type": "object", "properties": {}},
    },
    {"type": "wait_20261101", "name": "wait", "max_wait_seconds": 600},
]
```

The third entry has another shape. The wait tool is identified by its `type`, and it carries `max_wait_seconds`, which the example sets to 600. The example places it at the end of the list.

| | `run_tests` | `list_packages` | `wait` |
| --- | --- | --- | --- |
| Declaration | Custom tool | Custom tool | `"type": "wait_20261101"` |
| Has `input_schema` | Yes | Yes | No |
| Handling | Work runs in the background | Answered right away | The loop answers it as a wait call |

The difference between the two custom tools appears in the reply. A call to `list_packages` receives its final result at once. A call to `run_tests` with valid input first receives a running result, a `tool_result` block saying that work has begun and isn't finished:

```python
{
    "type": "tool_result",
    "tool_use_id": tool_use_id,
    "content": "Started the tests of api. They are still running.",
    "status": "running",
}
```

This pattern applies to models that support async tools.